**Builder first, then computed figures**

Knowing a variant's score from an earlier look at the run is no reason to write it into the HTML. On an extra results page for a hillclimb (the round-by-round improvement loop in the `claude-api` skill), each number is calculated from files on disk, and only once the report builder has been run. Those files are `results.jsonl`, `errors.jsonl`, `vN/change.*` and, for the split and the best variant, `_state.json`.